# House style for Claude tool definitions (Python)

These rules cover tools sent to the Claude API with strict tool use, the mode in which `strict: true` makes Claude's tool inputs obey the tool's JSON Schema.

**Rule 1. Work in order.** Write the `input_schema` first, add the strict flag second, and write the call handler third. The handler can count on a schema-matching `input` when the stop reason is `tool_use`.

**Rule 2. Put the flag at the top level of each tool.** `strict` is a sibling of `name`, `description` and `input_schema`, and every tool that needs it carries its own.

**Rule 3. Stay within the supported subset.** Strict tools use standard JSON Schema format with some limitations, so check those limitations before reaching for a keyword you have not used in a strict tool.

**Rule 4. Leave two toolsets unflagged.** The computer use entry `computer_toolset_20260801` and the browser use entry `browser_toolset_20260801` do not accept `strict: true`. Setting it on either one gets the request rejected.

**Model definition to copy from:**

```python
{
    "name": "get_weather",
    "description": "Get the current weather in a given location",
    "strict": True,
    "input_schema": {
        "type": "object",
        "properties": {
            "location": {
                "type": "string",
                "description": "The city and state, e.g. San Francisco, CA",
            },
            "unit": {
                "type": "string",
                "enum": ["celsius", "fahrenheit"],
                "description": "The unit of temperature, either 'celsius' or 'fahrenheit'",
            },
        },
        "required": ["location"],
        "additionalProperties": False,
    },
}
```

This object schema has two string properties. `location` is mandatory, `unit` is optional and limited to two values, and undeclared properties are shut out.